A program manager at a diagnostics company lists her team's chores in three columns: reading long documents, writing regulated ones, and running processes with many stages. She wonders how an AI vendor would divide that up. Bluenote, according to Anthropic's case study, built three types of specialized agents using Claude, and they line up with her columns. Document processing agents extract key information from scientific documents. Technical documentation agents create regulatory documents with proper citations. Multi-step workflow agents automate complex processes from start to finish. The case study describes Bluenote's agents as delivering support across the entire life sciences lifecycle rather than acting as isolated point solutions.